Messages API requests are covered by every OpenTelemetry setup that Claude Platform offers. The same is true of Message Batches API requests and of token usage. It makes no difference for these three whether a developer enables SDK tracing (from the Anthropic SDK), API tracing (from the Claude API), or the two together: each choice records them. The setups diverge on other items, such as server tools, which need API tracing, and client tools run by the tool runner, which need SDK tracing.